**Q: I've been doing SEO for years, and I assume the Bing Webmaster Tools - Automations.app plugin can watch my rankings and push new URLs to Bing for me. Is that right?**

No, it does neither. The Claude marketplace listing for Bing Webmaster Tools - Automations.app states that the plugin "does not track rankings or submit URLs." Both tasks fall outside its stated scope and have to be handled some other way. As for input, the listing says the plugin works with authorized data or exports. Its stated work is analyzing Bing search performance, diagnosing index and crawl issues, and prioritizing sitemap, backlink and content fixes.